**Drawing a horizontal line across a slide in XML**

A horizontal line results from giving a connector a `cy` of zero, as the PowerPoint patterns in the Pitch Agent plugin's pitch-deck skill (anthropics/financial-services) demonstrate:

```xml
<a:ext cx="5000000" cy="0"/>  <!-- Horizontal line -->
```

The same `<p:spPr>` block declares `prst="line"` and draws the stroke with `<a:ln w="12700">`, which encloses a solid fill color. Ahead of it comes `<p:nvCxnSpPr>`, grouping `<p:cNvPr>`, `<p:cNvCxnSpPr><a:cxnSpLocks/></p:cNvCxnSpPr>` and `<p:nvPr/>`. Together these two blocks make up the straight connector element, `<p:cxnSp>`.